A learning and development lead has been handed a problem: her company bought AI licenses for everyone, yet many staff never open the tool. She needs a plan for training and for peer support.

Norwegian Bank Investment Management (NBIM), which runs Norway's sovereign wealth fund, used two measures when it deployed Claude, as Anthropic's financial services guide to building autonomous AI agents describes. The first was training: all staff had to complete 30-minute modules, developed together with Anthropic, and the modules were mandatory. The second was an AI ambassador network, a group of 20 volunteers who drove adoption across departments. With 700 employees, NBIM paired a short required lesson for everyone with a small volunteer group promoting use from department to department. The lead can borrow both elements and the specific numbers as a reference point.